A user who types "what did the eng team do with INC-2023-Q4-011?" wants to know about the engineering team's role in that incident. In the example from Claude Academy's Vertex AI course, Claude recognized this focus when it was given the candidates from hybrid search (vector plus BM25). As a result, Software Engineering moved to the top position and Cybersecurity, previously the leader, fell behind it. The step that produced the corrected order was re-ranking.